**System prompt (Claude on Amazon Bedrock)**

A system prompt is a set of instructions given to Claude apart from the user's messages. Its job is to turn a general-purpose AI into a specialized assistant that follows specific guidelines and stays on topic. A developer who builds a chatbot for one use case with Claude on Amazon Bedrock uses it to control how the chatbot responds. For example, an AWS support bot should discuss AWS hosting, setup steps and related AWS services, and should leave out competitors and non-cloud topics.